**Q: If I report a bug in Cosmos by Harness, what actually comes back?**

A pull request comes back. The Claude Marketplace listing for Cosmos by Harness calls this capability "Ticket to pull request". It starts in one of two ways: you assign a ticket or you report a bug. From there, the agents plan the change, write the code and the tests, and open a pull request. Tests are written by the agents as part of this step, alongside the code, so a reported bug leads to a planned change with both pieces in it.